Returning to a draft after a week away, a protocol writer named Aisha cannot remember which layout the opening sections were built on, or whether it was hers.

The answer is in `waypoints/intervention_metadata.json`. The Step 2 Clinical Protocol Foundation subskill of the clinical-trial-protocol skill, part of Anthropic's `anthropics/healthcare` repository for Claude Code, stores its template choice there in two fields. `protocol_template` holds either `assets/[name].md` or the path the user provided. `template_source` holds either "directory" or "user_provided". For a template taken from the `assets/` directory, the entry looks like this:

```json
{
  "protocol_template": "assets/[name].md",
  "template_source": "directory"
}
```

If Aisha instead finds "user_provided" alongside her own file path, the draft followed the custom template she supplied.